# Timeline of a Zoom Meeting SDK Bot Session

This timeline follows a bot built according to the Meeting SDK Bot (Linux) guide in the partner-built Zoom plugin (anthropics/knowledge-work-plugins repository).

**Before the meeting is running.** A join attempt may fail with `MEETING_FAIL_MEETING_NOT_START`, meaning the meeting hasn't started; the guide says to retry until the start time. `MEETING_FAIL_MEETING_NOT_EXIST` also indicates a meeting that has not started, and it warrants another attempt only while the end time still lies ahead.

**While the owner is absent.** The bot joins with an OBF ("on behalf of") token issued for a Zoom user. Until that user arrives, the bot can receive `MEETING_FAIL_OBF_OWNER_NOT_IN_MEETING`. The recommended action is to retry, since the owner might join soon.

**On entry.** The callback `onMeetingStatusChanged` reports `MEETING_STATUS_INMEETING`. The bot obtains an `IMeetingRecordingController` from `meetingService->GetMeetingRecordingController()` and checks it for null. It then asks for permission with `CanStartRawRecording()` and calls `StartRawRecording()`. A result other than `SDKERR_SUCCESS` from either call ends the sequence; otherwise the bot subscribes to raw audio and video.

**When recording ends.** The `stop()` method of the guide's sample `RecordingSession` class removes the subscriptions first. It calls `unSubscribe()` on the audio helper and on the video renderer, each only if it exists, and afterwards calls `StopRawRecording()` on the recording controller.

**After leaving.** A mixed bot pipeline captures raw data first and post-processes it once the bot has left. The guide's other typical outputs depend on the media type: PCM audio feeds a WAV/FLAC encoder or a streaming transcription pipeline, and YUV420 video feeds an FFmpeg transcode to MP4 or a frame-by-frame computer-vision (CV) pipeline.